**Finding your connectors, skills, and plugins in Claude Desktop for Claude for Government**

A Claude for Government user who wants to connect a service, install a plugin, or add a skill does all three from one place in the Claude Desktop sidebar. That place is called Plugins, or Customize on earlier versions of the app. Someone who opens it and cannot find an item they were expecting should take the question to their organization's owner.